**Q: New to caching. If I inject fresh context on the fifth turn, does Claude reprocess turns one through four?**

No. Claude API prompt caching matches the prompt from its beginning, and a change invalidates only what comes after it. A message added at turn 5 invalidates nothing before turn 5, so the cached earlier turns stay readable.

Placing the same context in the top-level system prompt has the opposite outcome. That text renders ahead of the whole conversation, so every cached turn would be processed again uncached. For this reason dynamic context belongs in `messages`, either as a `{"role": "system", ...}` message on models and platforms that support it or as text in a user message elsewhere.